Chat, Code execution and file creation, Memory, and Web search are four capabilities that a Claude Enterprise custom role can grant or restrict. Chat gives access to chat on web, desktop, and mobile apps. Code execution and file creation allows running code and creating files in conversations. Memory allows using memory across conversations, and Web search allows searching the web in conversations.